A construction site supervisor uses an AI assistant only for tidying up reports and wonders whether years of directing crews would count for anything in making software. Kostiantyn Vlasenko, creator of the stress management app Respiro, found that this kind of experience counted for a lot.

Before Respiro, Vlasenko used Claude to automate work tasks such as Jira updates and posting meeting notes in Slack. He had only recently started using the Claude Code CLI, its command-line interface. Anthropic's May 1, 2026 profile reports that he quickly saw his project management background as more important than coding skills. "I have a lot of experience managing real people," he said. "I realized this was the same thing, only managing agents inside my IDE, and I was really surprised how easy it was." An IDE is the editor environment where code is written.